**Large data sets over remote and local MCP connections**

An integration that runs locally can still hit performance problems when a list operation returns a large data set, and one that reaches an external service over the internet has an even stronger reason to receive results in smaller chunks. The Model Context Protocol (MCP) feature for both cases is pagination. Specification version 2026-07-28 calls it especially important for internet connections and also useful for local ones.